**I figured archiving an environment on the Claude API was just a way to tidy up my list. I can still spin up sessions on it afterwards, right?**

No, archiving has a functional effect. Once an environment has been archived with the Claude API's beta Archive Environment endpoint (`POST /v1/environments/{environment_id}/archive`), it cannot be used to create new sessions. Treat the call as taking that environment out of service for anything you plan to start later. If a script or service of yours still creates sessions against an environment such as `env_011CZkZ9X2dpNyB7HsEFoRfW`, switch it to a different environment before you archive that one, because session creation on the archived environment is not possible.